A newsroom's fact-checking tool uses Claude to search the web and open pages. The editor asks for less irrelevant material, fresh copies of fast-changing pages, and control over what comes back in responses. The developer has to map those wishes onto several dated `type` strings.

Web search and web fetch, both server tools on the Claude API that run on Anthropic's infrastructure, have capability-keyed versions. Old and new versions are all current, and the choice depends on whether the new capability is needed:

- `web_search_20260209` and `web_fetch_20260209` add dynamic content filtering over their predecessors.
- `web_fetch_20260309` adds a cache-bypass option.
- `web_search_20260318` and `web_fetch_20260318` add response-inclusion control.

A simpler newsroom feature that needs none of these can stay on `web_search_20250305` or `web_fetch_20250910`. No beta header is required for any of these versions, though model support varies by version.